**Adding a second or third agent without duplicating setup**

Teams that already run one agent on Claude Managed Agents often have part of the next agent's setup finished. Each run, called a session, combines an agent definition with a sandbox definition, and the sandbox definition can serve several agents at once. That shared piece is the environment. So the first question for a new agent is whether to reuse or create: check which environments exist already, and reuse a suitable one in place of building another.